`client.beta().organization().claude_tag()` is the entry point in the Anthropic Rust SDK (anthropic-sdk-rust) for an organization's Claude Tag resources, which are in beta. The resources reached from it, such as `slack_workspaces()` and `bundles()`, map to HTTP endpoints under `/v1/organizations/claude_tag/`. Every method accepts one params struct named for its operation, for example `BundleCreateParams`, and awaiting the call returns the type defined for that method.

```rust
// params is a BundleCreateParams; awaiting returns BetaClaudeTagBundle
client.beta().organization().claude_tag().bundles().create(params).await
```